Mei administers a Google Cloud project for a retail analytics team that reaches Claude from there. The team has finished looking over messages that Anthropic flagged, and she needs the right address and token to submit their decision from her `gcloud` setup.

On Google Cloud (Anthropic managed), the beta Respond to Review Case endpoint is called through `claude.googleapis.com`, with the project in the path. The bearer token is the output of `gcloud auth application-default print-access-token`:

```bash
curl https://claude.googleapis.com/v1/projects/$ANTHROPIC_GOOGLE_CLOUD_PROJECT/locations/global/claudeOrganization/invoke/v1/compliance/review/cases/$CASE_ID/respond \
    -H 'Content-Type: application/json' \
    -H 'anthropic-version: 2026-10-21' \
    -H "Authorization: Bearer $(gcloud auth application-default print-access-token)" \
    -d '{
          "determination": "no_violation"
        }'
```

Mei sets `$ANTHROPIC_GOOGLE_CLOUD_PROJECT` to her project and `$CASE_ID` to the `rvc_...` ID of the compliance review case, the record that lists the flagged messages. Only the first response counts, and the closed case can't be reopened.